**S3 and Redis `SessionStore` adapters: Python and TypeScript counterparts**

The S3 and Redis reference adapters in the Claude Agent SDK for Python, `s3_session_store.py` and `redis_session_store.py`, implement `SessionStore`, the protocol for keeping session transcripts in a storage backend. Each mirrors a reference implementation in the TypeScript SDK. The Python S3 adapter mirrors the one in the TypeScript SDK's `examples/session-stores/s3/` directory, and the Python Redis adapter mirrors the TypeScript SDK's `RedisSessionStore`. The Python versions are examples to copy into a project and are not part of the installed package.